The RIA Sign plugin for Claude, which handles electronic signing via WhatsApp, has twelve tools for managing envelopes (its term for signature requests), templates and the account. They are `get_envelope`, `list_envelopes`, `cancel_envelope`, `send_reminder`, `download_signed_pdf`, `save_template`, `edit_template`, `get_template`, `list_templates`, `list_contacts`, `get_usage` and `upgrade_plan`.